`Your connected GitHub account can't see <owner>/<repo>` is the Claude Code error for a pull request ultrareview whose repository the GitHub account connected to your Claude account can't read. It follows `/code-review ultra <PR#>` or `claude ultrareview <PR#>`. Usually the Claude GitHub app isn't installed on the owner or wasn't granted this repository (web-connected accounts need the app for private repos), or a different GitHub account is connected. Claude Code refuses the launch because the cloud clone would fail.